Marking comes before moving when a company offers zero data retention (ZDR) on Claude models. After ZDR access is on, mark each eligible end customer (one of your own customers) on their user profile, and only then shift their traffic to the workspace with ZDR. Don't tell an end customer that ZDR applies before access is on, their eligibility is recorded, the mark is set, and their traffic has moved.